A market researcher studying AI adoption wants to understand why some organizations use advanced models for certain jobs yet hold others back. Meir Amiel, Salesforce's President and Chief Trust and Infrastructure Officer, gave three reasons in an interview Anthropic published on December 18, 2026. Organizations are "understandably hesitant" to bring some workloads to frontier AI, he said, because the data is highly sensitive, the environment is regulated, or their trust requirements are especially high.

Amiel framed this as the next opportunity. He said the task is to keep raising the trust bar across four areas: security, privacy, governance, and customer control. The intended result, in his words, is that "more organizations can use these capabilities safely and with confidence." He added that there is still more work to do. The researcher can cite the three reasons as Amiel's assessment of why organizations hesitate.